**Qrp for Claude is just one hosted scanner, right?**

No. The Qrp plugin in the Claude marketplace includes two components, and the listing marks the one named Qrp as "Runs on your computer", which fits the plugin's description as a local cryptographic inventory. The second component is pqc-scan. According to the listing, pqc-scan inventories the cryptography in a codebase that a quantum computer would break and reports what the scan could not read. Adding the plugin to Claude therefore brings in both Qrp, which runs on your own machine, and pqc-scan.